**Q: Is it either/or? I want live output from Claude for the user, but downstream code expects a whole message object, so I've been planning to make a second, non-streaming call.**

One call covers both needs. In the Anthropic TypeScript SDK, `stream.finalMessage()` returns the complete `Anthropic.Message` object even though the response was streamed. Process the events for display, then await the finished message from the same stream:

```typescript
const stream = client.messages.stream({
  model: "claude-opus-5-6",
  max_tokens: 64000,
  messages: [{ role: "user", content: "Summarize the rules of chess" }],
});

for await (const event of stream) {
  // update the display
}

const finalMessage = await stream.finalMessage();
console.log(finalMessage.usage.output_tokens);
```

Pass `finalMessage` to the downstream code. You don't have to rebuild the message from individual events or send the request again.